**Q: What are the exact conditions for going back to a message thread after compaction forced me off one, and what history does the new thread get?**

This covers a conversation that sends the `compact_20260112` edit (compaction at a token threshold, in the one form allowed on a thread) and dropped `thread` because an async tool call was still running at a `compaction` block. Wait for a later `compaction` block that passes two checks: it has a summary, and no call is running at it. The earlier call finishing isn't the signal, and a block that fails either check leaves you without `thread`.

Once a block qualifies, start the next message thread (Messages API beta, header `message-threads-2026-08-12`) from that block alone, without the messages before it.